In self-hosted Claude Managed Agents, the server's `web_tools` settings govern which web tools agents may use and what they may read. An agent whose web tool configuration conflicts with those settings is refused: both saving the agent and starting a session with it return a `400` error. The last part of the error message identifies the cause. Two routes resolve the conflict, namely editing the agent so that it fits the server, or editing `web_tools` so that the server accepts the agent.